**Troubleshooting: a self-hosted Managed Agents session never leaves the queue**

**Symptom.** A Claude Managed Agents (beta) session on a self-hosted environment remains queued, and no error appears.

**Meaning.** No worker is claiming work. The lack of an error is expected, because a queued session waits instead of failing.

**Diagnosis.** Read the environment's queue statistics from outside the worker host, using your organization API key. With the Python SDK:

```python
import os

import anthropic

client = anthropic.Anthropic()

stats = client.beta.environments.work.stats(os.environ["ANTHROPIC_ENVIRONMENT_ID"])
print(f"depth={stats.depth} workers_polling={stats.workers_polling}")
```

`depth` counts items waiting to be claimed, and `workers_polling` counts workers that polled in the last 30 seconds.

**If `workers_polling` stays at 0,** go through each case that fits:

- For a worker that authenticates with an environment key, verify that the worker host has both `ANTHROPIC_ENVIRONMENT_KEY` and `ANTHROPIC_ENVIRONMENT_ID` set.
- For a worker you wrote yourself, verify that its polling requests carry the `Anthropic-Worker-ID` header. Workers that omit the header are left out of the count.

**A similar-looking problem.** A session that turns `idle` with a `requires_action` stop reason soon after a claim did reach a worker. When it has a memory store attached and shows no error event, suspect a mount failure: a worker that cannot mount the store writes the failure to its log and fails the work item without an error event on the session. Read the worker log in that case.